An account executive has just inherited a regional hospital supplier from a colleague who moved to another territory. She needs to understand the customer quickly, and she wants to be able to see what the summary rests on.

The Endgame plugin for Claude, which draws on a user's Endgame customer and prospect context, includes a skill called `account-brief`. Its marketplace listing says that it produces "a source-backed account brief for GTM work," where GTM means go-to-market. The phrase "source-backed" speaks to her wish for a summary with evidence behind it.

The skill is meant for requests such as an account overview, an account brief, account research, account prep or an account strategy snapshot. With the plugin added to Claude, she could write, "Give me an account overview of this supplier," or ask for an account strategy snapshot of it.